**What happens to a channel's Claude Tag routines when their creator leaves the company?**

*"Our teammate who set up the daily status job in #eng is gone and IT deactivated his Slack account. I figured the job would die with his account, but should I rebuild it?"*

There's no need to rebuild it. A routine (a standing job in Claude Tag) that was set up in a Slack channel continues to run after its creator leaves that channel, is removed from your Claude organization, or has their Slack account deactivated. If you'd rather it stop, anyone still in the channel can disable it by naming it to Claude. One-to-one direct message routines are different: they belong to the person's account and get turned off when that person is removed from the Claude organization.